An engineer at a language-learning app sent a large set of quiz-generation requests to Claude in one asynchronous job. Then her laptop restarted, and the terminal output was lost. She wants to know how the job is doing.

A job sent through the Message Batches API is a Message Batch, and its state can be watched in two places. The Claude Console shows it in the browser. Code can call the retrieval endpoint, `messages/batches/retrieve`, which the Python SDK exposes like this:

```python
message_batch = client.messages.batches.retrieve(batch_id)
```

Polling requires the batch's `id`, a value such as `msgbatch_01HkcTjaV5uDC8jWR4ZsDV8d`. The response to the create call contains it, and listing batches also returns it. Since she lost the creation response, she can list her batches with `client.messages.batches.list(limit=20)`, find the right `id`, and pass it to `retrieve`.